A developer maintaining a code-review bot on Claude Sonnet 5.6 has written a fragile routine that parses error text, finds stale reasoning in the conversation and deletes it. It runs whenever the Claude API returns the 400 saying a `thinking` block "is bound to a different conversation".

That 400 is the history-editing check: the system prompt, tool list, or an earlier message changed after the block was produced. Instead of stripping blocks manually, the bot can resend with `thinking.block_binding.prefix_mismatch_behavior` set to `"drop_block"`, under the beta `thinking-binding-controls-2026-08-01`. The header:

```
anthropic-beta: thinking-binding-controls-2026-08-01
```

And the request parameter:

```json
"thinking": {
  "type": "adaptive",
  "block_binding": {"prefix_mismatch_behavior": "drop_block"}
}
```

Without the header, the field itself causes a 400. This option recovers the request, and the bot's history-editing code still needs fixing afterward.